After flipping the switch that stops Anthropic's tips and offers to her staff and selecting "Turn off," Hannah scrolls up and down the page looking for a button to keep the change. She is the Primary Owner of a veterinary chain's Claude Enterprise organization, and she is unsure whether anything was stored.

There is no button to find. **Email updates from Anthropic**, the Enterprise setting that turns those emails on or off for members, saves automatically, with no Save button and no confirmation message. The switch position shows the current setting, so a switch in the off position means the setting is off.

A failure is announced explicitly. If the change doesn't save, this message appears: "Email updates from Anthropic could not be saved. You can try again." Hannah would then repeat the change. Even a saved change can take some time to take effect.